The onboarding email from a textile mill's network group says that the model proxy expects `X-Mill-Auth: Token <credential>` on each request. The developer of the loom-scheduling agents had assumed the credential would always travel as a bearer token. A self-hosted Claude Managed Agents server with `inference.provider: gateway` lets you set both halves of that header.

`inference.credentials.send_as.header` names the request header that carries the credential, and it is `Authorization` unless changed. `inference.credentials.send_as.scheme` is the word that comes before the credential. Its default depends on the header: `Bearer` under `Authorization`, and no scheme at all under any other header.

The mill's proxy wants a custom header and a leading word, so both must be set:

```yaml
inference:
  credentials:
    send_as:
      header: X-Mill-Auth
      scheme: Token
```

Leaving out `scheme` here would send the bare credential in `X-Mill-Auth`.